**Q: I pass all my servers through `options.mcpServers` in the Claude Agent SDK: a stdio one, an HTTP one, and an in-process one. Will they be ready for Claude's first turn, or can it start without them?**

The first turn waits for them, with slightly different rules by type of Model Context Protocol (MCP) server.

For a stdio, HTTP, or SSE server in `options.mcpServers`, the first turn waits until the server connects or fails, and the connection times out after `MCP_TIMEOUT` (30 seconds by default). This applies when the server has no cached tool list and doesn't provide your `permissionPromptToolName` tool. An HTTP or SSE server with a cached tool list causes no wait.

For an in-process SDK server, which executes inside your application, the first turn waits until it connects and lists its tools. Each connect attempt times out after `MCP_TIMEOUT`.